**My Anthropic federation rule already matches the Google service account's numeric ID. Isn't adding the email address redundant?**

Add it anyway. For Claude API Workload Identity Federation from Google Cloud, the rule that accepts identity tokens should list `claims.email` beside `claims.sub`, so a token passes only when both the stable numeric ID and the readable address match:

```json
"claims": {
  "sub": "104892101234567890123",
  "email": "inference-worker@my-project.iam.gserviceaccount.com"
}
```

Once `email` is pinned, the token has to carry that claim. Include `format=full` when requesting it from the metadata server, since a missing `email` is the most common Google Cloud-side cause of a failed exchange. Keep `sub` as well: Google never reuses it, which protects the rule if the account is deleted and recreated with the same email.